**Hedged request: two attempts, first finisher wins**

In Claude API latency work, a hedged request pairs a deadline with a duplicate. The application sends a task and waits. If the deadline passes without a result, it launches a second attempt at the same task and keeps whichever attempt finishes first. Both attempts may do the work, so the technique is restricted to operations that are safe to run twice. A task that only reads data and drafts a reply qualifies, while one whose tools send an email or place an order does not.